**Briefing: Sales Pipeline for GoHighLevel**

Sales Pipeline for GoHighLevel is a plugin for Claude from MakeBox, listed in the plugin marketplace on claude.com. It works on the deals that a team keeps in GoHighLevel and does four main jobs. It lays the deals out on a board, finds the ones that are stuck, gives the next step for each deal, and moves, updates or closes deals. Those changes have a condition attached: they happen after the user approves the exact change.

**Components.** The plugin has one connector and six skills. The connector, Makebox Ghl, connects to `mcp.makebox.ai`. Each skill covers one kind of task and carries a description of when to use it. The six skills are `find-stuck-deals`, `forecast-sales`, `more-gohighlevel-tools`, `plan-next-step`, `show-pipeline-board` and `update-deals`.

**Scope.** Although the name points to sales pipelines, the listing says the plugin brings all MakeBox tools for GoHighLevel, not only the deal tools. It puts the total at more than 700 actions, spanning contacts, conversations, calendars, workflows, invoices, emails, social posts, AI agents and more.

**Plan.** According to the listing, a single MakeBox plan covers all of these tools and also all MakeBox plugins for GoHighLevel.